**Page-supplied content in the Claude SDK browser toolset**

Page-supplied content, in the beta browser toolset of the Claude Python and TypeScript SDKs, is anything a webpage returns while Claude works in the browser. All of it is to be treated as untrusted. The category is broader than visible text: it takes in screenshots, console entries, network entries, the titles of tabs, and the names of downloaded files, along with the page text itself.